A platform team at a travel agency uploads itinerary plugins from several services and wants each error to describe exactly one attempt, so that its own logic decides when to resend. The Anthropic SDK retries failed requests by default, and with the Plugins API on Claude Platform that can send an upload up to three times per call.

Setting the retry count to `0` on the client that uploads makes each call send one request. The name varies by language: `max_retries` in general, `maxRetries` in TypeScript and PHP, `.maxRetries()` in Java, `MaxRetries` in C#, and `option.WithMaxRetries()` in Go.

One of the team's jobs is a shell script using the `ant` CLI, which has no option that turns retries off. That job can move to an SDK client, or it must allow that an earlier hidden attempt might have stored the upload.